**When Anthropic retries a failed connection to my Inference hooks endpoint, the clock restarts, yes?**

The clock keeps running. That single retry spends whatever remains of the same timeout budget. For Inference hooks (Claude Enterprise only), the verdict timeout measures the entire exchange with your AI security server: connection, TLS handshake, request and response. Your own processing is only one slice of it, so time lost connecting leaves less for the verdict.

File frames use a separate setting, **File verdict timeout (ms)**, and it also includes the time needed to send the frame. A large file frame traveling over a slow link can therefore time out on transfer.